**Allowed token audiences for a Claude connector's MCP server**

**Allowed token audiences** is the setting to update when an MCP server used as a Claude connector validates the token audience, for example through Azure App Service Authentication. Add the Microsoft Entra API app's Application (client) ID and its `api://` URI so that the server accepts tokens issued for the API. When the app registration issues v1.0 tokens, add the MCP server URL as well, since the `aud` (audience) claim can then be that URL. **Allowed client applications** is a different list and isn't the one to edit.